**Traffic routing location on the Claude Developer Platform**

Claude Developer Platform lets its users select their traffic routing location, meaning where Anthropic routes their traffic. The selection concerns routing, and Anthropic attaches two notes to it. Data is stored in the US. Data may also be processed for internal processes, such as safety-related review, product support or incident response, in countries where Anthropic or its affiliates operate.